**I already have a Pydantic model for my orders. In the `anthropic` Python SDK 1.x, should I keep converting it to a schema and handing that to `beta.messages.create()`, or is there a nicer way?**

Both work, but the `parse()` helper is usually the better choice when your schema comes from a Pydantic model. It takes the class itself as `output_format`, so you skip the call to `model_json_schema()`:

```python
# Works: the schema is passed as a raw dict
client.beta.messages.create(..., output_config={"format": {"type": "json_schema", "schema": Order.model_json_schema()}})

# Usually better: pass the class
client.beta.messages.parse(..., output_format=Order)
```

Pay attention to the kind of value each form takes in 1.x. `output_format` on `parse()` receives a type such as `Order`, whereas a raw dict schema for `create()` belongs in `output_config={"format": {...}}`.